In Claude Managed Agents (beta), every session thread has its own `usage` object, and that object includes `list_cost` (consumption priced at public list rates) and `active_seconds`. The Java and PHP SDKs spell these fields `listCost` and `activeSeconds`; the C# and Go SDKs use `Usage`, `ListCost` and `ActiveSeconds`. Each thread's numbers are rounded on their own and leave out the session's running-time cost. Adding them up therefore won't reproduce the session's `list_cost` exactly. Treat the session-level value as authoritative.